**Go/no-go checklist before accepting the Platform Zero Data Retention terms**

Use this list if your company serves its own customers ("end customers") through Claude Platform and plans to offer them zero data retention (ZDR) on the models that Anthropic's end-customer eligibility check covers. Acceptance is the step that gives you Anthropic's ZDR eligibility list. Done too early, it can also extend ZDR to end customers who aren't eligible, so treat any "no" below as a reason to hold.

1. **Have you read Anthropic's guidance on separating eligible traffic?** Read it before anyone accepts the terms. Separation means keeping requests from eligible end customers apart from all other requests.
2. **If you separate traffic by workspace, do you have Legacy ZDR?** That approach depends on it. If you lack it or can't tell, follow Anthropic's instructions for platforms without Legacy ZDR.
3. **Is traffic separated in every organization that offers ZDR?** All of them must be done before you accept in any one, because acceptance in a linked organization can switch ZDR on in the others.
4. **Do you know which organizations are linked?** Unless your organizations are linked, plan a separate acceptance in each.
5. **Has the Verification Portal stayed silent about linking?** If it proposes linking your organization to another, stop and talk to your Anthropic account team. A link is not something you can reverse yourself.
6. **Is the rest of the work scheduled?** The overall order is to check end customers against Anthropic's criteria, separate eligible traffic from the rest, and mark the eligible end customers after creating user profiles. Every end customer that you mark needs a user profile, so count the profiles that are still missing.